A shift supervisor notices that alerts from the identity system get thorough treatment only when her one specialist is on duty. She wants the same depth on weekends.

In the Artemis security platform, as Anthropic's case study describes it, Claude-powered investigation agents take over when a detection fires. They formulate hypotheses, query across log sources, correlate signals, and produce reports containing severity assessments and clear chains of reasoning. Deep domain expertise for each log type is encoded into each investigation; the case study names Okta, AWS CloudTrail, Entra ID and Crowdstrike. Because the expertise is part of the investigation itself, it applies regardless of which analyst is on shift, which is the consistency the supervisor is missing.